An engineer is writing a log-triage tool in Rust. It runs on laptops, where AWS keys sit in `~/.aws/credentials`, and on servers, where they arrive as environment variables. A first draft had its own code for finding the keys in each place.

The Anthropic Rust SDK makes that code unnecessary when calling Claude on Amazon Bedrock's `bedrock-runtime` endpoint. `bedrock::ClientBuilder::from_env()`, from `anthropic::platforms::bedrock`, uses the default AWS credential providers, such as `~/.aws/credentials` or the `AWS_ACCESS_KEY_ID` and `AWS_SECRET_ACCESS_KEY` variables. Parameters come from `MessageCreateParams::builder()`, and `client.messages().create(params).await?` sends the request.

```rust
use anthropic::{
    platforms::bedrock,
    types::messages::{MessageCreateParams, MessageParam},
};

#[tokio::main]
async fn main() -> anthropic::Result<()> {
    let client = bedrock::ClientBuilder::from_env()
        .region("us-west-2")
        // Required for models numbered 4.6 or lower
        .default_header("anthropic-version", "bedrock-2023-05-31")
        .build()?;

    let params = MessageCreateParams::builder()
        .model("global.anthropic.claude-opus-4-6-v1")
        .max_tokens(256)
        .messages([MessageParam::user("What does exit code 137 mean?")])
        .build();
    let message = client.messages().create(params).await?;
    println!("{}", message.text());
    Ok(())
}
```

The `default_header` line is there because this example calls Claude Opus 4.6.